When Claude's organization settings allow something that a computer's device policy (MDM) forbids, or the reverse, the more restrictive rule wins. That precedence governs installing artifacts as apps, a beta feature that Team and Enterprise admins can manage from either location. Permitting apps in just one place therefore does not override a tighter rule in the other.